**Three Tinyphone skills for when something goes wrong, compared**

Tinyphone is a plugin in the Claude marketplace for managing iPhones. Three of its skills deal with trouble of different kinds: a feature that fails, a phone that disappears and a request that Tinyphone cannot fulfil.

| Skill | Kind of trouble | What it covers |
|---|---|---|
| tinyphone-guided-access | Guided Access fails on an iPhone or iPad | Why it will not start or will not end |
| tinyphone-lost-phone | An iPhone managed by Tinyphone is lost or stolen | Locking with a message, ringing, seeing where it is, unlocking when found, erasing |
| tinyphone-cannot-do | A request is beyond Tinyphone | What Tinyphone cannot do |

The skills differ in scope. The Guided Access skill names iPad as well as iPhone, and its treatment of start-up failures takes in three topics: being outside an app, the Accessibility Shortcut and the iOS 26 "Guided Access Unavailable" reports. The lost-phone skill is described only for an iPhone that Tinyphone manages.

The third skill exists so that an assistant states a limit and does not pretend that Tinyphone can do something it cannot. Asking Tinyphone to set up a phone from the chat calls for it, as does asking it to read messages or photos. Location appears in two places: seeing where a lost or stolen managed iPhone is falls under tinyphone-lost-phone, while a request to read where someone is falls under tinyphone-cannot-do.